Imagine noticing, while streaming one worker of a dynamic workflow in Claude Managed Agents (beta), that it has gone off course. You can't message that worker, and its thread ID can't be used to interrupt it. What you can do is ask the agent to stop the run, which stops the run's threads. Viewing stays unrestricted, since each worker can be listed, read and streamed like any child thread. The server creates these workers on the workflow's demand, outside the limit of 25 child threads, and each one is an ordinary `session_thread`.